Claude Mythos Preview is listed for programmatic tool calling on a single platform, the Claude API, where the feature is used through the Messages API. Programmatic tool calling lets the model write code that invokes your tools in a code execution container, using tool version `code_execution_20260120` or later. Claude Platform on AWS, Claude Models on Google Cloud (Anthropic managed), and Microsoft Foundry (hosted on Anthropic) do not list Claude Mythos Preview for it.